The basic loop for compaction on demand, a beta feature of the Claude API, summarizes the entire conversation while the application waits. Two options alter that loop, and they can be combined. Compaction that keeps recent turns leaves the latest turns word for word, so the summary covers only the older ones. Compaction in the background lets the summary request run while work continues, and the application swaps in the returned block when it arrives.